**Request rules in Resumable Messages**

The request rules of the Resumable Messages beta set which fields can change when a request resumes a Claude turn. A resumption token allows only certain differences. If a field, a beta header, the user profile or a block differs from what the token allows, or if `max_tokens` is too low, the API returns a 400 `invalid_request_error` with `resumption_request_changed` in `error.details.error_code`. A change in key order can count as a difference. The developer corrects the request and sends the same token. The feature's beta header is `resumption-2026-10-08`.